`CLAUDE.md` receives feedback from Claude's pull request reviews. When a review flags a mistake for the second time, the correction is added to `CLAUDE.md` as part of that same review. Because the review reads `CLAUDE.md`, the mistake is caught from the next PR onwards. The review also flags cases in which a change has made `CLAUDE.md` outdated.